Researcher Anil relies on a citation-cleanup procedure that he keeps on his workstation in `~/.claude/skills/`. He now moves between Cowork, Claude Code cloud sessions, and cloud threads in a project, and he has been pasting the text into each one because it isn't available there.

The procedure is a personal skill, a folder with a `SKILL.md` file under his home directory. Cowork sessions and cloud sessions don't read that folder on his machine. One step covers all three places he works: he enables the skill for his claude.ai account. That makes it available in Cowork sessions, cloud sessions, and cloud threads in a project. Account skills are managed at claude.ai/customize/skills/yours.

One exception applies if his lab runs a self-hosted environment: some sessions there don't load the account's skills.